**My employer has zero data retention with Anthropic, so I assume my Claude Max account is covered too, including when I run Claude Code with it?**

No. Anthropic's zero data retention (ZDR) agreements concern certain commercial products, including the Anthropic Messages API and Claude Code on Enterprise plans. Consumer products such as Claude Free, Pro and Max are not among the products to which ZDR applies, and neither is Claude Code used from an account on one of those plans. ZDR applies only to eligible Anthropic APIs, Anthropic products that use the customer's Commercial organization API key (including Claude Code accessed via the API), and Claude Code for Enterprise plans.